**Choosing a Claude model from C#**

A C# developer decides which Claude model answers a message while building the request. With the Anthropic SDK for C#, that choice is written as a value such as `Model.ClaudeOpus5_6`. The value is assigned inside the `MessageCreateParams` request object, to the property called `Model`.

```csharp
AnthropicClient client = new();

MessageCreateParams parameters = new()
{
    MaxTokens = 1024,
    Messages = [new UserMessageParam("Hello, Claude")],
    Model = Model.ClaudeOpus5_6,
};

var message = await client.Messages.Create(parameters);
```